`per-turn-control-2026-07-01`, `thinking-token-count-2026-05-13` and `thinking-display-updates-2026-08-18` are `anthropic-beta` values that Claude Desktop on 3P sessions can send on newer models such as Claude Sonnet 5.5. If an LLM gateway or provider refuses one with HTTP 400 or 422, the session resends the request without that value. Claude Desktop 19.39161.0 or later does the same after an HTTP 403 whose error message names the value. After any other refusal, each message on those models fails until `toolSearchEnabled` is set to `false` and users quit and reopen Claude Desktop.